A logistics company runs a freight-rate research agent whose commands must browse carrier websites. The platform engineer wants those commands on the open internet but unable to touch the cluster's own control endpoint.

In self-hosted Claude Managed Agents on Kubernetes, the `cma-sandboxes` Helm chart runs the sandbox pods where agent tools execute. It blocks four private ranges by itself: `10.0.0.0/8`, `172.16.0.0/12`, `192.168.0.0/16`, and `100.64.0.0/10`. A cluster's API endpoint usually has a public address, so with `egress.mode: publicInternet` sandboxes could reach it. List it under `egress.clusterCIDRs` in `cma-values.yaml`, along with any pod, service, or node range outside those four.

```yaml
egress:
  mode: publicInternet
  clusterCIDRs:
    - 203.0.113.10/32   # the cluster's API endpoint
```

On GKE, print the endpoint with your cluster's name:

```bash
gcloud container clusters describe my-cluster --format 'value(endpoint)'
```